A sheet-music retailer has six agents in production and a recurring calendar reminder to "check whether the built-in tools changed." The developer who set it worries that an update could quietly alter what the agents have to work with.

The toolset name in Claude Managed Agents addresses that worry. In `agent_toolset_20260401`, the suffix `_20260401` identifies a version. The toolset is a versioned, static resource: when the underlying tools change, a new toolset version is created instead of the existing one being altered.

Any agent whose `tools` entry has `"type": "agent_toolset_20260401"` therefore gets a known set: `bash`, `read`, `write`, `edit`, `glob`, `grep`, `web_fetch` and `web_search`. The retailer's developer keeps the full string, suffix included, in all six configurations and can tell from it exactly which toolset each agent receives.